During code review at a tutoring startup, Ibrahim notices that a teammate described a new function to Claude with two words: "gets time." The assistant runs on Amazon Bedrock, and he wants concrete advice to leave in his comment.

That text is the description in the tool's JSON Schema, which helps Claude understand when and how to use a tool function. A good description explains what the tool does, when to use it and what it returns, in about 3 to 4 sentences. Parameters need detailed descriptions as well.

For a Python function defined as `get_current_datetime(date_format="%Y-%m-%d %H:%M:%S")`, Ibrahim could suggest: "Gets the current date and time. Use it when the exact time is needed, such as before setting a reminder. Returns the timestamp formatted with `date_format`." He would also ask for a separate, detailed description of `date_format` itself.